The `tools` list in a streamed Claude Messages API request holds one definition per tool. The example definition has three keys: `name` identifies the tool, `description` says what it does, and `input_schema` describes the object of arguments that it takes. A weather tool written for the Anthropic Python SDK looks like this:

```python
tools = [
    {
        "name": "get_weather",
        "description": "Get the current weather in a given location",
        "input_schema": {
            "type": "object",
            "properties": {
                "location": {
                    "type": "string",
                    "description": "The city and state, e.g. San Francisco, CA",
                }
            },
            "required": ["location"],
        },
    }
]
```

Here `location` is the single property, it is a string, and it is required.